Comparing the performance of ad campaigns and explaining trends in Google Ads and Google Analytics data are tasks that one Claude marketplace plugin covers using read-only tools connected to it. A marketer could, for example, ask how two campaigns compare or what trend the analytics show. The piece that handles this analysis is named `google-reporting`, and it comes included with FlaiData's Flai Google plugin.